Lucas, a student, is about to join his first Model Context Protocol (MCP) working group meeting. He has been careful and polite on GitHub, and he assumes that chat rooms and live meetings are informal spaces where the project's rules of behavior don't reach.

That assumption is wrong. The MCP project's Code of Conduct applies in every repository, channel and meeting. It covers an issue in an SDK repository, a message in the `#general` channel on Discord and a remark in a working group or interest group meeting alike.

Lucas needs no invitation or role to attend or speak at a meeting, and the Code of Conduct holds for him there all the same. Before he attends, he should check the calendar at https://meet.modelcontextprotocol.io/ and read the project's Antitrust Policy as well.